**Once Claude finishes a deck refresh, how do I know what it touched, and does it check that the slides still look right?**

The deck-refresh skill in Anthropic's pitch-agent plugin covers both. After the last edit, Claude is told to report how many values were updated across how many slides, list what changed, and name the flagged items (possibly derived figures outside your mapping) that it did not change. The skill's sample report opens with "Updated 11 values across 8 slides." Claude also runs visual verification checks on every edited slide. The concern is that a number that got longer, such as `$485M` becoming `$1,205M`, might overflow its text box or push a table column width.